A Slack thread in Claude Tag normally keeps one session, which resumes each time people reply. Three events swap it for a new one, each with its own timing. If a retention policy, the Compliance API, or another deletion removes the session, the new one waits until somebody mentions Claude in that thread. If the session gets stuck and fails, the next message posted there starts the replacement. For an immediate swap, with the old session archived and a fresh one rereading the thread, send:

```
@Claude !restart
```